**Q: How do I put a hard cap on Claude Code spending? Is lowering effort enough?**

Lowering effort doesn't give you a cap. The effort level and Claude's own pace are non-deterministic influences on how much Claude Code spends, meaning the outcome is still up to the model.

For a limit that is enforced rather than left to Claude, use a deterministic control, one that you configure. Your options are `--max-turns` or `--max-budget-usd`, each used together with `-p`, or a spend limit you've set. A budget you need to stay under is something Claude can't see from the code alone, so no default will know about it until you set it up.